Two branches of a language-tutoring business each run their own self-hosted Claude Managed Agents server, and both moved worksheet storage to a new location in the same week. At the first branch, older worksheets still load. At the second, every older worksheet fails with a `500` error.

The difference is the kind of store that each branch left behind. In the Files API, which is in preview on self-hosted servers, files stay in their first file store. The first branch came from a bucket, and a server can still read an earlier bucket as long as it has access to it. The second came from a directory, and files in an earlier directory return a `500` error until the server is changed back to that directory.

The first branch should keep its old bucket and the server's access to it. The second must change back to read those worksheets.